Under the quote-build skill in Anthropic's Claude for Manufacturing plugin, the customer quote "states what was quoted, not how it was estimated." Its assumptions name the drawing revision priced to and the tolerances as read. The skill's example wording is "priced to PN-4471-B Rev 2; unspecified tolerances ±0.005 in per the drawing's general note". Any capability flag, such as a tolerance tighter than the plant has demonstrated on a process, is included as a statement of scope.